**Q: The Windows troubleshooting checklist in the Zoom plugin lists callback methods and error codes. Do those hold for whatever Meeting SDK version I've installed?**

Not necessarily. The "Common Issues & Troubleshooting Checklist" for Windows, part of the partner-built Zoom plugin for Claude in the anthropics/knowledge-work-plugins repository, is written for Zoom Meeting SDK v6.7.2.26830. The checklist warns that different SDK versions have different required callback methods, different error codes and different API behavior, so a method list or a code number may not match another release.

Your installed version can be found in two places. One is the file `SDK/x64/version.txt`. The other is the Details tab in the properties of `sdk.dll`. Compare what you find there with v6.7.2.26830 before relying on the checklist's tables.